Rosa, a backend developer, has added several extensions to Claude Code over the past months and has lost track of them. She wants one place to see what she has, switch a few off, and delete the rest.

In a Claude Code session, that place is the **Installed** tab of the `/plugin` panel. Plugins are the packages that add skills, agents, hooks, and MCP servers to Claude Code, and this tab lists hers with actions to enable, disable, update, or uninstall each one.

She can get there in two ways. The first is to run `/plugin` and press **Tab** to reach **Installed**. The second suits the moments when she already knows what she wants to do: each of these commands opens the panel so she can make that change there.

```text
/plugin enable
/plugin disable
/plugin uninstall
```